Running the Claude API quickstart in Ruby is done with `bundle exec ruby quickstart.rb`, and that command depends on some earlier setup. The project directory is initialized with `bundle init`, the SDK is added with `bundle add`, and `quickstart.rb` opens with a `require` statement. One word appears in both the `bundle add` command and the `require` line, because the Anthropic Ruby SDK's gem is called `anthropic`.

```bash
bundle init
bundle add anthropic
bundle exec ruby quickstart.rb
```

```ruby
# first line of quickstart.rb
require "anthropic"
```